Lena, a product manager at a garden-supply retailer, wants support staff to circle buttons on a shopper's page and scroll it when the shopper gets lost. Her developer asks which switches control that.

The store uses the Zoom Cobrowse SDK, which is configured through initialization settings. The zoom-cobrowse-sdk skill in the partner-built Zoom plugin (anthropics/knowledge-work-plugins on GitHub) ties features to settings by name. Annotation tools, such as drawing and highlighting, map to two settings: `allowAgentAnnotation` and `allowCustomerAnnotation`. Letting agents control the customer's page, a feature called remote assist in which the agent can scroll the page, maps to `remoteAssist`. The skill also links hiding sensitive data from agents to `piiMask`.

For Lena's request, the developer reads about `allowAgentAnnotation` and `remoteAssist` in `references/settings-reference.md`, along with the skill's examples `examples/annotations.md` and `examples/remote-assist.md`.